Before her company leaves Claude Enterprise for Claude Desktop on its own cloud provider (Claude Desktop on 3P), an office manager wants a company copy of the organization's data on file. She has the Owner role and plans to request it on Friday and fetch it after the weekend.

Both parts of that plan need changing. The feature is the organization export, and only the Primary Owner of the Claude Enterprise organization can run it. The download link also expires after 24 hours and may work only once, so the Primary Owner should download the file right away.

This export is for the organization's records. Moving history into Claude Desktop on 3P is a separate step, which each user does by running an import on their own computer.